**Our proxy streams Claude's answer to the browser and also saves a final copy. How do I make the saved copy include the citations?**

Accumulate them as they arrive. In a Claude API stream, each `citations_delta` holds exactly one citation object at `delta.citation`. Append it to the `citations` list of the current `text` content block. Assigning instead of appending would keep only the latest one. In Python, with `event` as a parsed event and `current_block` as the text block dict being built:

```python
if event["type"] == "content_block_delta":
    delta = event["delta"]
    if delta["type"] == "text_delta":
        current_block["text"] += delta["text"]
    elif delta["type"] == "citations_delta":
        current_block.setdefault("citations", []).append(delta["citation"])
```

The result has the shape of a non-streaming response, with text blocks that carry their own `citations` lists.